**`AppliedEdits` and `ClearedInputTokens` (C#, Claude API beta)**

`AppliedEdits` is the collection of context edits reported on a beta response in the Anthropic C# SDK, and each edit exposes `ClearedInputTokens`, the number of tokens it cleared. The collection is reached through `BetaMessage.ContextManagement`, a field that sits apart from the content blocks. Because that field is nullable, the pattern `is { } ctx` guards the access.

```csharp
if (resp.ContextManagement is { } ctx)
{
    foreach (var edit in ctx.AppliedEdits)
        Console.WriteLine($"cleared {edit.ClearedInputTokens} tokens");
}
```